A car-repair garage uses an agent to price jobs, and the agent gets parts prices through a function in the garage's own backend. The developer's client runs that function only once the session reports that it has paused. Some price requests now hang while the agent visibly carries on drafting labour estimates.

The session runs on Claude Managed Agents and was created with async tools (`async_tools={"type": "enabled"}` in the Python SDK), which let the agent keep working while calls are open. Such a session holds the status `running` as long as anything else can continue, so `session.status_idle` might never arrive for a call that waits on the client.

The trigger belongs on the call's own event. When `agent.custom_tool_use` appears on the stream with `evaluated_permission` set to `allow`, the client starts the parts lookup at that moment and sends the result back.